**New to this. Can the simulator telemetry show which app got launched or which hardware button was pressed?**

It can. Claude Code's `claude_code.host.mobile_simulator.action` OpenTelemetry event (v2.1.213 or later) records actions handled by Claude Desktop's built-in iOS Simulator tools, and some action types add their own attributes. These include:

* `sdk_host.bundle_id` on `launch` calls, holding the app's bundle identifier, or `"invalid"` if the identifier fails validation.
* `sdk_host.button_name` on `button` calls, holding the hardware button the call named, for example `"HOME"`.
* `sdk_host.text_length` on `text` calls, giving the length of the text the call asked to type.
* `sdk_host.point_count` on `touch_path` and `touch2_path` calls, giving the number of gesture samples.

All of these values are strings, including the length and the count.